A helpdesk product routes simple tickets to `claude-haiku-5-5` and hard ones to `claude-opus-4-8`. The developer wants cut-off replies continued on both routes and needs an allowlist for the router.

Both models support Resumable Messages, the Claude Platform beta (header `resumption-2026-10-08`) that continues a stopped turn with a resumption token. The full list of supported models:

- Haiku: `claude-haiku-5-5`
- Sonnet: `claude-sonnet-5-6`, `claude-sonnet-5-5`, `claude-sonnet-5`
- Opus: `claude-opus-5-6`, `claude-opus-5-5`, `claude-opus-5`, `claude-opus-4-8`
- Fable: `claude-fable-5-2`, `claude-fable-5-1`, `claude-fable-5`
- Mythos: `claude-mythos-5-2`, `claude-mythos-5-1`, `claude-mythos-5`

The router should enable the feature only for these fourteen IDs. A supported model doesn't guarantee a token on every stop, so the reply handler still checks whether each response includes one.